The Admin API gained organization webhooks in beta on October 20, 2026. Its `/v1/organizations/webhooks` endpoints registered webhook endpoints for two event types about user profiles, which identify an organization's end customers to Anthropic. The first type covered Anthropic restricting or banning one of those profiles, and the second covered the restriction or ban ending. Requests used the `webhooks-2026-10-07` beta header, and organizations contacted their Anthropic account team to request access.